Two tool names, `get-routes` and `get-schedules`, make up the full tool list shown for a travel plugin in the Claude marketplace on claude.com. Both belong to Rome2Rio, the plugin whose tagline is "Discover how to get anywhere." Its listing describes showing ways to travel by train, bus, ferry, car, flight or combinations of these, and it names no tools besides that pair.